**Starting a ralph-loop run: which script, which arguments**

Before the ralph-loop Claude Code plugin can feed a prompt back to Claude repeatedly, its state file `.claude/ralph-loop.local.md` has to exist. Three values go into it: a prompt taken from `$1`, an iteration cap taken from `${2:-0}`, and a completion promise (the text that marks the task as finished) taken from `${3:-}`. Leaving out the second argument yields 0, and leaving out the third yields an empty value. In the plugin-dev plugin-settings reference's real-world examples, the file that accepts these arguments and creates the state file is `scripts/setup-ralph-loop.sh`.

```bash
#!/bin/bash
PROMPT="$1"
MAX_ITERATIONS="${2:-0}"
COMPLETION_PROMISE="${3:-}"
```